The Claude Code GitHub Action (anthropics/claude-code-action) limits Claude's git work to creating and pushing commits. According to the action's FAQ, Claude does not merge branches, rebase, force push or carry out other destructive git operations there. It is also configured never to push to any branch other than the one where it was invoked, meaning either its own branch or the branch of the pull request.